`"skills"` in the `strictPluginOnlyCustomization` array, a Claude Code managed setting, locks the skills surface. Claude Code then stops loading skills from `~/.claude/skills/` and `.claude/skills/`, custom commands from `~/.claude/commands/` and `.claude/commands/`, and both skills and commands under `--add-dir` directories. Three groups keep loading: bundled skills, skills in the managed policy directory, and skills from plugins other than skills-directory plugins (the plugin folders users keep under `~/.claude/skills/` or `.claude/skills/`).

```json
{
  "strictPluginOnlyCustomization": ["skills"]
}
```